**I'd guess Qonto customers only let the AI agents handle tiny payments at first, just to test them. Is that what happened?**

Qonto's AI Lab made the same guess, and it turned out to be wrong. Sophie Cornay, the lab's Business Unit Manager, said: "We were quite surprised to see transfers of 100,000 euros with agents. We were thinking maybe people would start with a very low amount, and no: when they trust, they just do it." Qonto is a business banking and bookkeeping platform whose in-app agents run their most complex work on Claude. The agent prepares the transfer, but the money moves only after the customer gives final approval, a step that Qonto keeps by design.